Priya reviews software for a wealth management firm, and an advisor has asked her to look at a tool that promises client-specific tax comparisons. She wants to know what technology sits underneath it and what shapes its output.

The tool is the J.P. Morgan Asset Management (55ip) connector in the Claude marketplace. According to its listing, 55ip's ActiveTax Technology® enables advisors to do two things. They can generate personalized Tax Transition Proposals, which cover moving a client portfolio to a new investment strategy, and they can compare different realized capital-gain scenarios. The listing says this work is based on the client's investment preferences and tax-budget preferences, so both belong in Priya's notes as the basis of the comparison.

She also records the listing's limits: the capability is for existing 55ip clients only, and the 55ip MCP generates proposals without creating transactions.